Languages, frameworks, testing rules, directory roles, call boundaries and rate limits are all things Claude Code can be told up front. For an insurer's customer portal, that meant recording that the claims-api backend uses Python 3.12 and FastAPI, the portal uses TypeScript and React, and each endpoint requires a test. It also meant saying what `portal/`, `claims-api/` and `intent/` hold, that only claims-api may call the internal claims-core system, and that claims-core allows 50 requests a second. Claude Academy's AI-native SDLC playbook puts these under Conventions and Architecture in its example CLAUDE.md, the file Claude reads at session start.